**Computer use limitations that also affect browser use**

The computer use tool gives Claude control of a whole desktop through screenshots and coordinates, and it has general agent limitations: latency, vision accuracy and prompt-injection risks. All three carry over to the browser use tool (`browser_toolset_20260801`), where Claude acts on webpages in a browser your application runs. Because the pages are live, everything they supply counts as untrusted input, and Claude's actions there can have real effects.